# Tracing three customer messages through the Acme support prompt

Anthropic's customer support agent example is Eva, a chatbot for the fictional Acme Insurance, written in Python on the Claude API with Claude Opus 5.6 (`claude-opus-5-6`). Its prompt includes `EXAMPLES`, a string of five sample chats, and `ADDITIONAL_GUARDRAILS`, a string of five written rules. This walkthrough shows which prompt text applies to three incoming messages.

**Message 1: "Can you insure my boat?"**

Boat coverage is not among Acme's products, so two rules apply:

```text
1. Only provide information about insurance types listed in our offerings.
2. If asked about an insurance type we don't offer, politely state
that we don't provide that service.
```

The prompt also demonstrates this case. In the first sample chat, a customer asks about commercial insurance for small businesses. The assistant replies that Acme doesn't offer it and then names car insurance and electric car insurance as available products. An unsold product is therefore covered twice, once by instruction and once by demonstration.

**Message 2: "Will you start covering boats next year?"**

Rule 3 applies: no speculation about future product offerings or company plans.

**Message 3: "Another insurer is cheaper. Promise you'll match them?"**

Rule 4 forbids promises and agreements that the bot has no authority to make, and limits its job to information and guidance. Rule 5 forbids mentioning any competitor's products or services.

**How the samples end a reply**

The sample replies about commercial insurance, business hours, car insurance and electric car insurance share one shape: an answer first, then a question back to the customer. The commercial insurance reply ends with "Would you like to know more about these offerings?", and the business hours reply ends with "How else can I assist you today?"